An online seller of handmade candles wants to confirm that his payment processor's payouts really reached his bank, and his books are in Zoho Books. The month-end-prep skill in Anthropic's Small Business plugin cannot find those payouts as ledger lines, because the Zoho Books connector has no bank-transaction list. For a Zoho Books ledger, Step 3 of the close therefore goes straight to the CSV match described in `paypal-settlements.md`: the processor's settlement report is compared against the **bank statement** that the owner uploads. Claude is told to ask for the statement at the same moment as the Profit and Loss export, so the candle seller gets both requests together.